**Seeing the MCP version in an HTTP header**

Marguerite operates the gateway in front of a retailer's AI tool servers. She wants to log which protocol edition each call uses, and her current workaround digs through every request body to find it.

For Model Context Protocol (MCP) traffic on the Streamable HTTP transport, the value is also available in a header. In version `2026-07-28`, each request declares its version under the `io.modelcontextprotocol/protocolVersion` key of its `_meta` field, and on Streamable HTTP the same value is carried in `MCP-Protocol-Version`:

```http
MCP-Protocol-Version: 2026-07-28
```

Marguerite can log that header at the gateway. It accompanies the `_meta` declaration and does not replace it, so a client on Streamable HTTP sends the version in both places with the same value. The header rule is stated for Streamable HTTP specifically.